**Q: I run our Canvas courses and assumed Claude had no connection to Canvas at all, so students would have to go somewhere separate. Is that right?**

That assumption is mistaken. Claude for Education, Anthropic's offering for universities, has an integration called the Claude LTI, and it can be set up in Canvas by Instructure. The Claude Help Center covers this in its Claude for Education collection, in an article titled "Set up the Claude LTI in Canvas by Instructure." Search for the name "Claude LTI" when you look for it. The same collection also has a getting-started article for Owners and Admins, the roles that set up Claude for Education at a university.